The **Allowed models** of a seat tier in Claude for Government, which set the models members see in Claude Desktop, need care when an agency holds devices on an older version of the app. Newer models can need a newer version of Claude Desktop. Administrators in that situation should keep allowing the models that those members use today.